**My teammate wants to look at all our Claude API latency results first and then agree on what counts as a win. Seems efficient. Any reason not to?**

Yes: a rule picked after you've seen its result can be bent toward the outcome you already like. In a measured latency search, where many speed changes to a Claude API workload are weighed against each other on an eval, the plan and the decision rules go into the report file before the first comparison runs. The same discipline applies stage by stage, so you record one stage's results before you read the next stage's.

Rules aren't frozen forever. If one has to change partway through, change it and write the reason beside it in the report.